Unless told otherwise, Anthropic emails a Claude Enterprise member once an admin approves or denies their request for a higher spend limit. A Python script can resolve the request without that email by passing `suppress_notification=True`. Approval goes through `.approve("slir_01AbCdEfGhIjKlMnOpQrSt", amount="75000", suppress_notification=True)` and refusal through `.deny`, both under the beta path `client.beta.organization.spend_limits.increase_requests`. Reading `id` and `status` on the return value confirms the outcome. Either method requires the `write:spend_limits` scope on an Enterprise Admin API key.

```python
client = anthropic.Anthropic()

increase_request = client.beta.organization.spend_limits.increase_requests.deny(
    "slir_01AbCdEfGhIjKlMnOpQrSt", suppress_notification=True
)

print(f"id: {increase_request.id}")
print(f"status: {increase_request.status}")
```